On a build machine, Priya runs several Claude Code processes side by side, each configured with a command that renews its cloud credentials. She notices that when one process is running that command, the others wait for it. She wants one particular process to go ahead and run the command on its own.

The commands in question are `gcpAuthRefresh` and `awsAuthRefresh`. Setting the environment variable `CLAUDE_CODE_DISABLE_AUTH_REFRESH_LOCK` to `1` makes a Claude Code process run its refresh command itself, with no waiting while another process runs it. She sets it in the shell that launches that process:

```bash
export CLAUDE_CODE_DISABLE_AUTH_REFRESH_LOCK=1
claude
```

The variable requires Claude Code v2.1.286 or later, so Priya should confirm that the machine's installation is at least that recent.